Two machines at Farah's company got the same mistyped Agent Proxy key, yet they behave differently. On a fresh VM, `claude self-hosted-agent-proxy run` exits with status 78. On the older VM, no such exit happens, but its readiness check fails.

Both are expected from Claude Code's self-hosted Agent Proxy. When `run` has to download the proxy, an expired or mistyped key ends it with 78, the status for refusals that no restart fixes. A version that is no longer supported does the same. Where the proxy is already downloaded, a refused key shows up instead as `/readyz` answering 503.

Farah should therefore watch both signals. `GET /readyz` is served over plain HTTP on the health listener, `:8081` by default, and answers 200 once Anthropic has accepted a heartbeat.